# Troubleshooting: Claude Desktop shows gateway limits wrongly or not at all

These entries are for an LLM gateway, other than a Claude apps gateway, that reports limits to Claude Desktop by answering `GET /api/oauth/usage`.

**The spend limit is missing from Settings > Usage.** Inspect `extra_usage`, the object that carries the spend limit's amounts. It needs all five fields: `is_enabled`, `monthly_limit`, `used_credits`, `utilization` and `currency`. `is_enabled` has to be `true`, and `currency` has to be three capital letters, such as `USD`. One absent or malformed field hides the spend limit from users.

**Only one of several spend limits appears.** This is expected. Each `spend` entry states its period in `group` (`daily`, `weekly` or `monthly`), and Claude Desktop displays a single one: the entry marked `"is_active": true`.

**The limit is on the page, but no notice appears above the message box.** Look at `resets_at`, an ISO 8601 time. When the entry has no reset time in the future, the user gets the page entry and no notice.

**Several people see identical limits.** Their credential helper may print one key for all of them, so each person takes the key's limits for their own. Answer `404` in that case. A `404` is also the response that shows no limits.

**You want to test a fix.** Trigger a new request. Opening **Settings > Usage** sends one right away, followed by one every five minutes while the page stays open in the active window. The app also asks when it starts, when the user returns to it, and after a limit resets. If no request ever arrives, check the authentication method: with a static API key or the `x-api-key` auth scheme, Claude Desktop doesn't request the limits.